Connecting an application to Claude Platform on AWS raises questions about authentication and configuration. SigV4 and short-term API keys both figure in authentication, and an order of precedence governs which credentials win when several are available. There is also a `workspace_id` to account for, and requirements on the region. The SDK client that this setup applies to is `AnthropicAWS`.